A technical writer is assembling a handover sheet for a new operations team. For each automated login to Anthropic she wants its label, which identity provider it trusts and what permissions the resulting token carries.

Five read-only strings on the `anthropic_federation_rule` data source in the Anthropic Terraform provider (public beta) supply this for a federation rule, the authorization rule binding an external OIDC identity to Anthropic. `name` is an admin-chosen slug identifier, and `description` is optional free text. `issuer_id` is the tagged ID of the issuer whose tokens the rule accepts, while `issuer_name` is that issuer's display name at read time. `oauth_scope` holds the OAuth scopes granted on the minted token, separated by spaces in one string.

```hcl
output "handover" {
  value = {
    name   = data.anthropic_federation_rule.ops.name
    issuer = data.anthropic_federation_rule.ops.issuer_name
    scopes = data.anthropic_federation_rule.ops.oauth_scope
  }
}
```